**Preparing a Python environment for orchestrator and worker calls**

Running `export ANTHROPIC_API_KEY='your-key'` puts an Anthropic API key in the environment, and `pip install anthropic` installs the SDK for Python. With those two commands done on Python 3.9 or a later version, a machine meets the technical requirements of the orchestrator-workers recipe that appeared in the Claude Cookbook on December 19, 2024, in which one LLM plans subtasks and others complete them.